"Fast Routing Questions (Ask First)" is the opening list in the Zoom Apps SDK forum checklist that ships with the Zoom plugin for Claude. It holds three questions. The first asks about the running context, such as `inMeeting`, `inMainClient`, `inWebinar` or `inImmersive`, among others. The second asks how the SDK is loaded: by NPM import, or from the CDN through `window.zoomSdk`. The third concerns the Marketplace configuration, meaning the domain allowlist, the scopes and the required capabilities.